A developer maintaining a small inventory service sees one route hang without answering, while another fails whenever it writes a record. The Debugging Guide for the coding agent in the archived `anthropics/riv2025-long-horizon-coding-agent-demo` repository covers both symptoms under backend issues.

For an API that isn't responding, it advises logging the incoming request's method, URL, body and headers, so that what the endpoint received is visible:

```javascript
console.log('[Endpoint] Request received:', {
  method: req.method,
  url: req.url,
  body: req.body,
  headers: req.headers
});
```

For failing database operations, the guide gives three actions. Log queries before execution, check the connection status, and verify that data types match the schema. The hanging route calls for the request log, and the failed write calls for the database checks.